**Organization-shared environments for Claude Tag**

An organization-shared environment gives Claude Tag (Claude in Slack, on Team and Enterprise plans) broader network access than Trusted access, its starting level of package registries and developer hosts. Create it from the Cloud environments page in Organization settings, choose a more permissive level, and pin it on the scope, such as a workspace or channel, that needs it. Full access allows any domain. Do not create the environment at claude.ai/code: environments made there belong to your individual account and never appear in the picker.